An agent produced an odd result yesterday, and the developer wants to find out why. In Claude Managed Agents, the evidence is the session itself, provided that nobody deleted it when the run ended. Deletion is permanent, so a cleanup step that deletes sessions also destroys the material needed for this investigation. Sessions left in place remain available as the debugging record, and the tool for looking at them is the Console session viewer.